For an anniversary issue, a literary magazine wants Claude to answer 150 editorial questions about one very long epic poem. Nobody needs the answers today, and the draft script pastes the whole poem into every question.

The Message Batches API, which processes Messages API requests asynchronously at 50% of standard prices, supports prompt caching, so a single large document can be shared by all requests in the batch. With the Anthropic Python SDK, the developer builds the system blocks one time and puts `cache_control` on the block that holds the poem:

```python
shared_system = [
    {"type": "text", "text": "You are a literary analyst."},
    {"type": "text", "text": large_document_text,
     "cache_control": {"type": "ephemeral"}},
]

params = MessageCreateParamsNonStreaming(
    model="claude-opus-5-6",
    max_tokens=16000,
    system=shared_system,
    messages=[{"role": "user", "content": question}],
)
```

Every request's `MessageCreateParamsNonStreaming` receives `system=shared_system`, and the user message shrinks to the editor's question.